A facilities manager named Tomás is thinking about installing the Operations plugin from Anthropic's knowledge-work-plugins repository. He has looked at the plugin's configuration, and the software his team uses every day is not among the products set up there. He assumes the workflows won't fit his team.

The plugin's CONNECTORS.md file says otherwise. It describes plugins as tool-agnostic, meaning that they describe workflows in terms of categories, such as ITSM, project tracker and knowledge base, rather than specific products. The `.mcp.json` file pre-configures specific MCP servers, the connectors that link the plugin to outside tools, but any MCP server in that category works. So the question for Tomás is whether his tool has an MCP server and belongs to one of the categories. If it does, he can connect it even though `.mcp.json` does not pre-configure it.